**Q: Beyond the mechanics, what larger role does Anthropic see for skills? Where does it think the payoff is?**

In its article "Building agents with Agent Skills," dated January 22, 2026, Anthropic said it was converging on an architecture for general agents, with skills providing a paradigm for shipping and sharing new capabilities. Agent Skills are folders of instructions, scripts and resources that package domain expertise for agents to load on demand. Anthropic located the payoff in shared knowledge, arguing: "The real value emerges from the collective knowledge base we build together: capturing expertise, transferring it across teams, and making every agent more capable than the last." The architecture it described combines an agent loop, an agent runtime, MCP servers and a skills library.